**Propagation time for role changes in Claude Enterprise**

Role changes in a Claude Enterprise organization may take up to 15 minutes to take effect across the platform. Members may also need to refresh their browser before the updated access shows. An admin verifying role-based permissions should allow for that window when testing whether a feature has been granted or restricted for a member.